# Design note: hosts, cookies and request checks for a site inside an MCP App view

**Context.** An editor at `https://editor.example.com` will run in an `<iframe>` inside an MCP App view in Claude. A view is one rendered instance of the app's UI.

**Sandbox host.** A connector's views load from its own sandbox host under `claudemcpcontent.com`. Leaving `ui.domain` unset gives each conversation a different host. Setting it lets conversations share one host, though the design must not assume sharing in every conversation.

**Session storage.** The editor gets no session from Claude, `document.requestStorageAccess()` is rejected, and a session in another tab is not dependable. Setting `ui.domain` on the view's `ui://` resource lets the editor use `localStorage` in the frame. It also permits cookies in browsers that allow cookies in embedded sites. The session cookie carries these attributes:

```text
SameSite=None; Secure; Partitioned
```

**Server rules.** All four are needed to protect a signed-in user's data:

| Case | Rule |
| - | - |
| Framing | Send `frame-ancestors` to restrict which pages can frame the site |
| Session-cookie request that changes data or opens a WebSocket | Accept only if `Origin` is the site's own origin |
| Session-cookie request with `Sec-Fetch-Site` of `cross-site` | Refuse, unless `Sec-Fetch-Mode` is `navigate` or `Origin` is the site's own origin |
| Response containing the user's data, including scripts and style sheets | Return `Cache-Control: no-store` |

**Moving between pages.** The editor can submit forms to its own origin and navigate its own frame, but it can't navigate the Claude page. Redirects in the frame need review, because Claude has to allow the final destination and every intermediate origin.